**Before enforcing the MCP server named in an assertion**

A developer about to start verifying which MCP server an identity assertion (a signed JWT) names should tell customer administrators in advance, and the setup documentation should spell out the value to use. The reason is that an identity provider may fill the field with whatever an administrator entered, or may send an array. This field is the `resource` claim of Enterprise Managed Auth, the feature on Claude Team and Enterprise plans that connects an organization's users to a connector without individual OAuth consent screens.